A developer building a recipe assistant keeps all instructions in one place: her code starts every conversation by pushing "Use metric units" as the first item of the `messages` array with the role `system`. The Claude Messages API does not allow this. A `role: "system"` message inside `messages`, called a mid-conversation system message, cannot be the first entry when it carries content. It exists for instructions that become relevant partway through a session.

Rules that hold from the opening turn go in the top-level `system` field, which comes ahead of every message:

```json
{
  "system": "Use metric units in every recipe.",
  "messages": [
    {"role": "user", "content": "How do I make flatbread?"}
  ]
}
```

If the cook later switches to a vegan mode, she can append that instruction as a `system` message after a `user` turn, on a model that supports the feature.